Aprotinin, desirudin, ecallantide and brolucizumab are four of the references in the Binder Gauntlet developability panel, and each carries a qualified status. Aprotinin is listed as marketed and suspended for some years after a safety trial. Desirudin (hirudin variant 1) was marketed and later commercially discontinued. Ecallantide, an engineered Kunitz domain, is marketed with an anaphylaxis warning on its label. Brolucizumab, a single-chain Fv, is marketed with a post-marketing immunogenicity and retinal-vasculitis signal. The back-tests page took these statuses from public record and did not re-verify them.